**Where in the UI is this UUID hiding?**

*Editing an AWS KMS policy for Claude's customer-managed encryption key. It wants a `<COMPARTMENT_UUID>` per workspace. Which Console screen shows it?*

Go to the Data retention page of the Claude Console at https://platform.claude.com/data-controls/retention. A dropdown menu at the top of that page selects the workspace, so choose the one you want first. Then look under **Encryption key** and copy the value labeled **Compartment ID**. That value replaces `<COMPARTMENT_UUID>` in the key policy, where it names the workspace as one allowed to use the key. To allow several workspaces, switch the dropdown to each in turn and copy each workspace's Compartment ID.